**A teammate says every MCP secret in a Managed Agents vault renews itself, whatever its type. True?**

That overstates it. Vaults in Claude Managed Agents (beta header `managed-agents-2026-04-01`) store two forms of MCP credential, and auto-refresh belongs to one of them: the OAuth credential. The other form is a static bearer token. So check which form each of your MCP credentials takes before counting on refresh. When a stored credential needs a change from your side, the API has an update operation, UpdateCredential, at `POST /v1/vaults/{vault_id}/credentials/{credential_id}`. Both forms live inside a vault, the container of Anthropic-managed credentials that you attach to a session with `vault_ids`.